Months ago, Hana switched off automatic summarizing in Claude Code because she wanted to decide for herself when her history gets condensed. Now, deep into a firmware project, every message she sends comes back with `Context limit reached`, and `/context` shows a `Context exceeds` warning at the top.

With auto-compact off, Claude Code will not free the space for her, so resending the message doesn't help. She has two ways out, both typed in the session. If the warning names `/compact`, she can run it to summarize earlier turns and keep working. Otherwise, or if she prefers to start over, she runs `/clear`. Until she runs one of them, messages keep failing with `Context limit reached`. In `-p` output, the same failure reads `Prompt is too long`.